The `hello` profile belongs to the NVIDIA OpenShell policy example in Anthropic's claude-quickstarts repository, a reference for limiting the network access of each kind of Claude Managed Agents agent. Its task file, `managed-agents/self-hosted-sandboxes/openshell-policy/policy/profiles/hello/task.md`, describes agents that fetch public web pages and summarize them. According to that file, these agents should need read access to the sites a task names, through curl, and nothing else.